**We're putting Zoom calls into a React Native app for our support agents and field staff. Am I right that share and chat controls are optional in the Zoom plugin's scenario for this?**

Yes. The React Native Meeting SDK reference in the partner-built Zoom plugin, found in Anthropic's knowledge-work-plugins repository, includes a support/field workforce app among its high-level scenarios. In it, agents join support calls and optionally use share and chat controls. Joining the call is the core activity, and those two controls are extras that agents may use. The same scenario warns that Android/iOS parity is not guaranteed, so per-platform settings are tuned independently.